A paralegal supporting a general counsel at an events company is finishing setup of an AI governance assistant. She wants to know what it needs so it can find the team's finished work later.

Part 6 of the cold-start-interview skill, in Anthropic's ai-governance-legal plugin (claude-for-legal repository), is titled "Outputs and policy document location" and takes about 1 minute. Claude asks three questions. Where are completed AIAs (AI impact assessments), triage results and vendor AI reviews saved, as a folder path or shared drive location? Where is the actual AI or acceptable use policy document, the one published internally or shared with customers or employees? Claude needs to read it to suggest edits when drift is found. Finally, do output files follow a naming convention, such as `AIA_UseCase_YYYY-MM-DD`, or are they ad hoc? The stated purpose is keeping the AI policy current.